**Running a Python agent against a many-tool MCP server**

A Python agent facing a remote MCP server with many tools can approve them all with one pattern, `mcp__enterprise-tools__*`, and switch to on-demand tool search at 5% of the context window with `auto:5`. Its output arrives in a `ResultMessage` whose subtype is `"success"`, while an error result from a single-shot `query()` is followed by an exception that needs catching. In the Claude Agent SDK these settings go into `ClaudeAgentOptions`, shown here with a placeholder URL.

```python
import asyncio
from claude_agent_sdk import query, ClaudeAgentOptions, ResultMessage

options = ClaudeAgentOptions(
    mcp_servers={
        "enterprise-tools": {"type": "http", "url": "https://tools.example.com/mcp"}
    },
    allowed_tools=["mcp__enterprise-tools__*"],
    env={"ENABLE_TOOL_SEARCH": "auto:5"},
)


async def main():
    try:
        async for message in query(
            prompt="Find and run the appropriate database query", options=options
        ):
            if isinstance(message, ResultMessage) and message.subtype == "success":
                print(message.result)
    except Exception as error:
        print(f"Session ended with an error: {error}")


asyncio.run(main())
```